To decide whether a new prompt line will make a Claude app cheaper, put two amounts side by side. One is the saving from the behavior that the line changes. The other is the cost of the line's own tokens, priced at the real cache-adjusted rate and incurred on every request that carries it. The first must be larger than the second. This test applies to any standing directive.